Before opening a pull request, Omar let a background `/code-review --fix` run in Claude Code patch his branch. It changed five files, and he wants all five back. After `/rewind` and **Restore code**, only two reverted.

Those two are the files Claude had already edited in Omar's conversation. The background review is a subagent, and for any subagent other than a forked skill running in the foreground, rewinding restores only files Claude previously edited in the conversation. The subagent's edits to other files stay. The same limit applies to a skill with `context: fork` that runs in the background, which is the default for such skills.

For the three remaining files, Omar uses version control, such as Git, to return them to their committed state.